Owen, a platform engineer, built a link so teammates could install an internal Claude Code plugin from VS Code. Everyone who clicks it gets the same message: `Invalid plugin installation URL`. The plugin's name is spelled correctly, and he typed the marketplace's name just as the team knows it.

The marketplace's name is the thing to fix. The Claude Code VS Code extension's `install-plugin` URL rejects a marketplace name in its `marketplace` parameter and expects the marketplace's source. A source is a GitHub `owner/repo`, an `https://` URL, or a git SSH address such as `git@github.com:owner/repo.git`. A correctly formed link, here for Anthropic's official marketplace, looks like this:

```text
vscode://anthropic.claude-code/install-plugin?plugin=code-review&marketplace=anthropics/claude-plugins-official
```

Owen puts his repository's `owner/repo` after `marketplace=` and sends out the corrected link.